`export ANTHROPIC_LOG=debug` is the shell command that puts the Anthropic Python SDK into debug logging. From then on the SDK logs request bodies along with its per-request line, and because prompts travel in the request body, they show up in the log output. Credentials can appear in debug logs too. Keep any such logs private.

```bash
export ANTHROPIC_LOG=debug
```